A student clones a classmate's project and opens it in VS Code. He wants to ask Claude Code about the code, but he has not read the project's configuration and would prefer that it stay out of play for now.

Claude Code 2.1.323 added a trust prompt to the VS Code extension for this moment. It appears before the first session in a folder the user hasn't trusted. If he declines, the folder's settings and MCP servers are left unused.

The same release helps him follow long commands. The extension's chat now shows the live output of a running Bash or PowerShell command, placed under that command's card. When a build or test run is in progress, he can read its output there as it arrives.